**Could someone lay out the Helm steps start to finish? Setup made our server certificate, and I don't want to break pods mid-change.**

For a Claude Enterprise MCP tunnel on Helm with a setup-issued server certificate, a domain or ID correction has five ordered steps:

1. Prepare the `helm upgrade` command with `--set setup.force=true`, and don't run it yet. Argo CD users skip this.
2. Remove the stored domain.
3. Run setup immediately, with the prepared command or an Argo CD full sync with no `setup.force`.
4. After setup passes, wait for any rollout to end, with no gateway pod `Terminating`.
5. Restart the pods.

The risky window opens at step 2: once the stored domain is gone, new pods can't start until setup passes. Research preview tunnels need release 3.0.0 or later.